# Questions and Answers: Dashboards and Panels in Grafana Assistant

**What is Grafana Assistant?**
It is a multi-agent assistant from Grafana Labs that is powered by Claude and operated through natural language. When Anthropic's case study on Grafana was written, Claude Sonnet 3.7 and Claude Haiku 3 were its main models.

**Can it build a whole dashboard?**
Yes. The assistant produces complete dashboards made up of multiple panels. It chooses the visualizations, crafts the titles and descriptions, and decides where the panels go, all of which typically take significant time and expertise.

**How long does dashboard creation take?**
The case study said that tasks like this now happen in minutes through natural language conversations, which lets teams concentrate on interpreting insights and taking action instead of wrestling with query syntax.

**Can it repair or restyle panels?**
It can. The assistant has specialized tools for fixing problematic panels and for adjusting visual elements across multiple panels at the same time, with color schemes as one example. Other tools query metrics and navigate between Grafana views.

**What did the case study say about the models' performance on this work?**
Writing about Grafana's use of Claude Sonnet 3.7 and Claude Haiku 3, Anthropic reported that Claude consistently showed superior performance on the requirements of observability data. Generating accurate visualizations was one of the examples given, and understanding database queries was the other.

**Why did Grafana use more than one model?**
According to the case study, drawing on a family of models let Grafana optimize for both deep technical analysis and quick responses, based on the specific use case.